Fingerprints get printed by one person and judged by another when a Claude Enterprise MCP tunnel is checked. The engineer who runs the stack prints a certificate authority (CA) fingerprint for every install. Adding CAs that a proxy might still serve is shared work, with an Owner helping. The engineer then hands the list over, and the Owner alone does the final comparison against **Certificates** and goes through the tokens. That division of labor belongs to the "Check each tunnel" procedure.